`/debug [issue]` is a Claude Code command that does two things. It enables debug logging for the current session, and it prompts Claude to diagnose the problem using the log output and the settings paths. The `[issue]` placeholder stands for the problem you want examined.

```
/debug [issue]
```